**How do I swap the secret that signs Claude apps gateway tokens without logging everyone out?**

Rotate the JWT signing secret in three rolls of the deployment:

1. Generate a new secret and set `session.jwt_secret` to an array with the old secret first and the new one last. Roll the deployment.
2. Once every replica has restarted, move the new secret to the front and roll again. From then on new tokens are signed with the new secret, while old tokens still verify.
3. Once every replica has restarted a second time, wait the `ttl_hours` session lifetime plus a margin. Then drop the old secret and roll a final time.

Following the stages in this order keeps existing sessions valid.